**What disappears along with an expired chat**

A product designer built a useful artifact during a Claude conversation and has not sent a message there in a long while. His company, on the Claude Enterprise plan, removes old conversations automatically. He assumes that only the messages would go and that the artifact would stay.

The automatic removal is the work of custom data retention controls, which let an Enterprise organization's Primary Owner or Owner set how long Claude stores chats and projects. When chats reach the end of their retention period, all of those chats are deleted, including chats within projects, and any artifacts within those chats are deleted too. His artifact would go with the conversation, permanently and with no recovery.

A chat's period starts from its last message. Custom periods set for projects supersede custom periods for chats.